Since the tools available to Claude depend on where you ask, you may be unsure what applies in a particular channel or DM. Claude Tag users can find out by asking Claude directly, in that same place. The prompt to send is: "what can you access from here?"